After a hackathon, a student requests a refund of her Claude Max subscription. Her entry, a campus lost-and-found matcher, still has a demo for judges next week, and she starts copying canned responses into it in case the Claude API balance disappears.

The live demo can stay. API credits already received from a Max, Ultra, or Team plan remain usable until they expire, even after a refund, a cancellation, or a downgrade to an ineligible plan such as Free or Pro. What changes is the supply: new credits stop when the plan ends.

Unused credits expire at the end of the billing cycle (monthly for annual plans) and don't roll over. She should confirm that the demo falls before the expiry date, which the Claude Console shows with the amount under **Promotional credits** at `platform.claude.com/spending/billing`.